**For which kinds of Claude apps is time to first token worth tracking?**

Track it wherever a person is waiting for the reply to begin. Time to first token (TTFT) measures how long a language model takes to generate the first token of its output once it has received a prompt, which makes it an important indicator of responsiveness. It is particularly relevant for interactive applications, chatbots and real-time systems, because their users expect quick initial feedback. An interactive tutoring app built on the Claude API is a typical case: a student asks a question and watches for the answer to start. With a lower TTFT the response starts sooner, and the experience feels more seamless and engaging.